The guided setup is Claude Code's assisted way of connecting a GitHub Enterprise Server (GHES) instance on Team and Enterprise plans. It generates a GitHub App manifest, then redirects the browser to the GHES instance, where the app is created in one click. Some environments block that redirect flow, and for those a manual setup exists as the alternative.